**Design note: feature mismatches in Claude Code**

A number of Claude Code messages report that a feature doesn't fit its surroundings. Grouping them by what the feature depends on makes them quicker to diagnose.

**Dependent on the thinking setting.** An effort level can be unavailable once thinking is switched off. The request errors are `effort '<level>' is not supported when thinking is disabled` and `Effort '<level>' isn't available with thinking turned off on this model`.

**Dependent on model or region.** Fast mode varies with both. `Staying on <model> for fast mode` and `<model> runs at standard speed · /fast switches to <model>` relate to Opus 5.6 and fast mode. ``'claude-opus-4-8' does not support the `speed` parameter`` is a fast mode error as well. For fast mode on Agent Platform, the regional message is `Fast mode needs Vertex region`.

**Dependent on a variable.** `1M context is turned off` is tied to `CLAUDE_CODE_DISABLE_1M_CONTEXT`, so that variable is the thing to check.

**Dependent on the Claude Code version.** Three parties can require a newer release:

| Who requires it | Message |
| :- | :- |
| A model | `Claude Code ... does not support this model; version ... or newer is required` |
| Auto mode | `Auto mode needs a newer version of Claude Code` |
| An organization | `Claude Code ... or later is required for your organization` |
| An organization's policy | `Claude Code ... is older than the minimum version required by your organization's policy` |